**We save Claude Fable 5.2 transcripts, thinking blocks included, and want to replay them from a second company account, possibly on a different model. Any catches?**

There are two. As of the November 9, 2026 launch, thinking blocks from Claude Fable 5.2 and Claude Mythos 5.2 worked only in the account that produced them or in an account linked to it. An unlinked second account falls outside that rule.

The second catch involves changing models. No other model read these two models' thinking blocks, so the API dropped those blocks on a model switch. It returned no error when doing so, which means a successful response doesn't show that the earlier thinking carried over. Anthropic named this silent drop as a breaking change from Claude Fable 5.1.